An interactive page is something you can ask Claude to make in Claude Science. It holds viewers for your results, such as protein structures, molecules or tables. You describe what you want in the chat, for example: "Make a page that shows this structure and lets me click each binding site." On Team and Enterprise plans, interactive viewers need **Artifacts** turned on.